Marcus administers laptops for a clinical software team in a HIPAA-ready Claude Enterprise organization. So far he has emailed developers a list of rules about what their coding assistant may run and hoped they comply. He wants the rules enforced.

Claude Code's managed settings do this, with one control per concern:

| Concern | Setting |
| :- | :- |
| Commands Claude runs | Permission rules |
| Hosts that sandboxed shell commands connect to | Required Bash sandboxing plus a locked list of allowed hosts |
| Hooks and mods added by developers and their plugins | The `allowManagedHooksOnly` key |
| MCP servers that load | Managed MCP configuration, such as a server allowlist |
| Where plugins are installed from | Marketplace allowlist or blocklist |

Marcus should check what still runs when `allowManagedHooksOnly` is set. Bash sandboxing isn't a security boundary, and anything else on the laptops needs his device management and firewall tools.